**What a `session.status_idled` handler does in a human-in-the-loop agent**

A `session.status_idled` webhook handler drives human review in the production pattern for Claude Managed Agents. It queues the case for a reviewer, and later the `user.custom_tool_result` event is POSTed so the session receives the answer. The data-tool handlers, such as functions running `pymongo` queries against MongoDB Atlas, are identical to those used with a streaming loop; the trigger is the only change. The Claude Cookbook fraud-review example sends that event from Python as follows:

```python
client.beta.sessions.events.send(
    session_id=session.id,
    events=[
        {
            "type": "user.custom_tool_result",
            "custom_tool_use_id": custom_tool_use_id,
            "content": [{"type": "text", "text": json.dumps(result)}],
        }
    ],
)
```